**Zoom Video SDK on macOS: full lifecycle, start to finish?**

The macOS Lifecycle Workflow page in the Zoom plugin for Claude, a partner-built plugin in Anthropic's knowledge-work-plugins repository, draws the lifecycle as a flowchart with eight stages. In order, they are:

1. Fetch token
2. Initialize SDK
3. Attach delegates
4. Join session
5. Start camera/mic/share
6. Process participant and media events
7. Leave session
8. Cleanup windows and SDK resources

The chart is a single line with no branches, so each stage leads directly to the next. Three stages come before the join, two happen between joining and leaving, and cleanup of windows and SDK resources follows the leave.